**Porting a job runner that defines an outcome and waits for a webhook**
*On hosted Claude Managed Agents, each job defines a session outcome, then our service sleeps until a webhook fires. Which half works on a self-hosted server?*

Neither half does. On a self-hosted Claude Managed Agents server, defining a session outcome returns a `400` error, and no webhook notifications are sent at all, so your service would wait forever. Replace the outcome by describing the task in a `user.message` event sent to the session. Replace the webhook by following the session on the event stream, and have your workers poll for work instead of waiting to be notified.